**Contributing to anthropics/knowledge-work-plugins**

The anthropics/knowledge-work-plugins repository on GitHub hosts only Anthropic's own plugins, which are built for Claude Cowork and also work with Claude Code. Its README warns that pull requests to the repository are not actively maintained. Anyone who wants to publish a plugin of their own is directed elsewhere: the submission goes to claude.ai/directory/manage. The same notice appears both at the top of the README and under its "Contributing" heading.